Before launch, a DevOps lead at a recruiting agency is writing a checklist for the service that will receive event notifications from Zoom. He wants to know what the receiving address must be able to do.

The partner-built Zoom plugin in Anthropic's knowledge-work-plugins repository sets this out under "Hard Requirements" in its guide "Server-to-Server OAuth With Webhooks." A webhook is an event that Zoom pushes to your endpoint, and receiving one in this pattern requires:

- a public HTTPS webhook endpoint;
- handling of the `endpoint.url_validation` event;
- verification of request signatures, and/or following Zoom's verification guidance.

Verification belongs on his list because webhooks don't use the backend's Server-to-Server OAuth token; they are verified via webhook secrets/signatures. The same list also requires responding `200` quickly. The plugin's zoom-webhooks skill is the one assigned to receiving events, handling URL validation and verifying signatures.